**`SandboxSettings` and `enabled` in the TypeScript Agent SDK**

`SandboxSettings` is the configuration type for sandbox behavior in the TypeScript Agent SDK (`@anthropic-ai/claude-agent-sdk`). You pass it as the `sandbox` option of `query()` to turn on command sandboxing and to configure network restrictions programmatically. Its boolean `enabled` field switches on sandbox mode for command execution. The default is `false`, so commands run without the sandbox until you set the field yourself:

```typescript
import { query } from "@anthropic-ai/claude-agent-sdk";

const messages = query({
  prompt: "Build and test my project",
  options: { sandbox: { enabled: true } }
});
```